**Q: Should I wrap my Claude call in extra handling for the case where the fallback credit token is rejected during a middleware retry?**

**A:** A token that fails doesn't fail the retry, so that case needs no handling of its own. A refusal can come with a fallback credit token, and the client-side refusal fallback middleware (beta) in the Claude SDKs passes that token along when it retries on a fallback model. It sends the token with `mode: "best_effort"`, and this mode is the reason the retry survives a token failure.

The guarantee covers the token only. A retry can still return an error for another reason, such as the 400 error from a fallback model that doesn't support your effort level or `speed`.